**Faster analysis and visibility into banking operations**

Faster routine analysis, support for financial decisions and deeper visibility into banking operations are the three outcomes promised by one listing in the Claude marketplace. These are the listing's own claims about what customers gain once Claude is connected to their banking data. The product that it describes is the Grasshopper Bank connector, an MCP server built for customers of Grasshopper Bank.